A department head notices that her team's most popular skill shows zero cost, day after day, and asks the administrator whether it is free or whether she can use the figures to charge other teams.

The figure is `estimated_overage_spend` from the Claude API's beta Get Skill Usage endpoint (`GET /v1/organizations/analytics/skills`), available on a Claude Enterprise plan to API keys with the `read:analytics` scope. It covers overage only. Usage covered by included seat allowances bills nothing and allocates $0, so a busy skill can show "0" while its users stay within their allowances.

The field is also an estimate, not a billing number. Spend in Claude Code, Cowork and Office Agent uses request-level skill attribution, while claude.ai chat spend is approximated in proportion to skill-invoking messages. For usage value independent of funding, the administrator can read the companion field `attributed_list_price`.